A puzzle magazine's developer wants the service that screens staff requests to Claude to survive a year without being touched, and asks what to do about payload parts that don't exist yet.

For Inference hooks, a Claude Enterprise-only feature, the protocol grows without breaking an AI security server that reads the fields it knows and skips the rest. The server ignores unknown fields anywhere in a frame (the payload Anthropic posts), unknown keys in `metadata`, new `source.application` values and content blocks with an unrecognized `type`. It also ignores messages whose `role` is neither `user` nor `assistant`, which a later revision may add. None of these is a reason to reject a request.

One area is excluded from skipping. A tool's arguments in `input` aren't protocol fields, so the scanner must examine them even when their names are unfamiliar.